**Telemetry content capture**

**Telemetry content capture** is a Config page setting in Claude for Government that extends the OpenTelemetry export from Claude Desktop. It adds prompt, response, and tool content for whichever categories an administrator selects, and no category is selected out of the box. Claude Desktop delivers the chosen content to the agency's own OpenTelemetry collector. Anthropic is never a recipient of it.